Before each client call, Nathan, an account executive, copies emails and slide notes out of Gmail and Google Drive and pastes them to Claude in Slack. He has asked IT to hook up his inbox for him, assuming only admins can add tools.

He can do it himself with a personal connector. A personal connector is a tool a user adds to their own claude.ai account, like Gmail, Google Drive or a custom MCP server. These are listed under **Customize > Connectors** at `claude.ai/customize/connectors`.

They differ from Claude Tag connectors, which an Owner or a Claude Tag admin adds and whose credentials belong to Claude's agent identity rather than to any user. Once Nathan adds Gmail and Google Drive to his account, they apply in his one-to-one DMs with Claude.